Routing Claude Code through a gateway changes what an organization's own encryption key protects. With a custom `ANTHROPIC_BASE_URL` sending traffic to an LLM gateway or proxy, the operational telemetry that Claude Code produces is not covered by customer-managed encryption keys (CMEK) on Claude Platform. Teams that would rather not have this telemetry at all can switch it off by giving the `DISABLE_TELEMETRY` environment variable the value `1`.